**Q: I've been assuming each Claude API request carries one tool, so I planned one call for weather and another for headlines. Is that necessary?**

No, one request can offer several tools. In the Anthropic Python SDK, put every definition in the same list and pass it to `client.messages.create` as `tools=tools`. The Claude Cookbook's extended thinking example offers Claude Sonnet 5.5 a `weather` tool with a required string `location` and a `news` tool with a required string `topic`:

```python
tools = [
    {
        "name": "weather",
        "description": "Get current weather information for a location.",
        "input_schema": {
            "type": "object",
            "properties": {
                "location": {
                    "type": "string",
                    "description": "The location to get weather for.",
                }
            },
            "required": ["location"],
        },
    },
    {
        "name": "news",
        "description": "Get latest news headlines for a topic.",
        "input_schema": {
            "type": "object",
            "properties": {
                "topic": {"type": "string", "description": "The topic to get news about."}
            },
            "required": ["topic"],
        },
    },
]

response = client.messages.create(
    model="claude-sonnet-5-5",
    max_tokens=16000,
    thinking={"type": "adaptive", "display": "summarized"},
    output_config={"effort": "xhigh"},
    tools=tools,
    messages=messages,
)
```

Here `messages` is your conversation list.